**I told my manager that only API calls can alter Claude Tag settings once read-only mode is on. Was that right?**

Not quite. Some Claude Tag settings aren't managed by the Claude Tag API at all, and read-only mode leaves those editable by hand. Two groups can change them: organization owners, and other people who are able to save the setting on a channel.

There is a side effect to mention as well. Saving an allowed setting on a channel can set that channel up, so it appears in the API's list of channels. The Claude Tag API is a beta feature for Claude Enterprise organizations only, and its read-only mode refuses a specific set of manual changes in claude.ai and Slack, not all of them.